**A shared CA across clusters**

A shared CA, on a Claude Enterprise MCP tunnel, is your own certificate authority (CA) used by more than one cluster that serves the tunnel. It is the recommended arrangement for a tunnel that runs on several clusters. A tunnel accepts two CAs at most, and replacing a CA needs spare room within that maximum. Clusters that use the same CA of your own keep that room available, whereas each install of the tunnel stack with a setup token adds a CA.